**We ship a prebuilt binary that our agent needs to run, plus a largish dataset. What machine does a Managed Agents cloud sandbox actually give us?**

A cloud sandbox in Claude Managed Agents (beta) is the Anthropic-hosted Linux container used by `cloud` environments. Its specifications are:

- **Operating system:** Ubuntu 24.04 LTS
- **Architecture:** x86_64 (amd64)
- **Memory:** up to 8 GB
- **Disk:** up to 10 GB

Build your binary for x86_64 Linux, and check that the dataset and working files fit within 10 GB of disk. Network access is configured on each environment, in one of two modes: `unrestricted` or `limited`. If the agent must download the binary or data, check which mode your environment uses. These figures don't describe self-hosted sandboxes, which run on your own infrastructure.